An IT manager at a property management firm already maintains rules about which employees can open which systems. Several agents are about to start work, and she wants two things: a record of what each one did, and no second permission scheme disconnected from the first.

Claude Managed Agents, Anthropic's suite of APIs for deploying agents at scale, provides both. Its audit trails record what each agent did, and it integrates with a company's existing access controls.

Anthropic groups related features under the heading of trusted governance. These give agents access to real systems with three things built in: scoped permissions, identity management and execution tracing. When a colleague later asks the manager what a particular agent did, the audit trail is the record she can consult.